**Hi! I'm wiring up adding and removing people on Zoom Revenue Accelerator teams. I guessed the manager-assignment scope would be `zra:write:team_managers:admin`, matching the others. Correct?**

That is not how the Zoom plugin's granular-scopes reference (in Anthropic's knowledge-work-plugins repository) spells it. It lists Assign Team Managers with `zra:write:team_manages:admin`, using "manages" rather than "managers". The full set of membership scopes it gives is:

- Assign Team Members: `zra:write:team_members:admin`
- Unassign Team Members: `zra:delete:team_members:admin`
- Assign Team Managers: `zra:write:team_manages:admin`
- Unassign Team Managers: `zra:delete:team_managers:admin`

Assigning uses the `write` action and unassigning uses `delete`. The unassign scope for managers does say `team_managers`, so the "manages" spelling shows up only on the manager-assignment scope.